**Can I confirm by myself that our install uses the CA that setup added, or does an admin have to be involved?**

For a Claude Enterprise MCP tunnel, the check is split between two roles. You print the install's certificate authority (CA) fingerprint, and an Owner (Owner or Primary Owner) compares it with the CA that setup added, listed under **Certificates**. The Owner reaches the tunnel's page from **Organization settings > Tunnels** in claude.ai. With a match, you move toward the tool call test, once no old pod is left on Helm or each added host has the new server certificate on Docker Compose. With a mismatch, revoke nothing and replace the CA that setup created.